**My Claude Code mod chains several zero-delay `$.clock.after` calls. How do I flush them in a test and leave the time where it is?**

Call `await clock.settle()` on the mock clock. It runs the timers that are already due, and a chain of zero-delay `$.clock.after` calls is exactly that case. The time doesn't move.

```typescript
const clock = mock.clock(on)
// Fire the event that starts the chain, then:
await clock.settle()
expect(clock.now()).toBe(0)
```

The clock comes from `mock.clock(on)`, with `mock` imported from `claude-code/testing`. It starts at `0`, which is why the check above still reads `0` after settling. For timers that are scheduled for later, use `await clock.advance(1000)`, which moves the time forward by that many milliseconds and runs each timer that comes due.